**Opus 4 and Opus 4.1 removal in Claude Code 2.1.68**

Opus 4 and Opus 4.1 were removed from Claude Code on the first-party API in version 2.1.68 of Anthropic's terminal-based coding tool. Users who had pinned either of those two models were automatically moved to Opus 4.6. The removal, as the Claude Code changelog states it, applied to the first-party API.